Running fewer reviews is one way to reduce spend on Claude Code Review, since the number of reviews is one of the two factors in what an organization pays, alongside the cost of each review. In repositories where fixes are pushed by PR Steward, the way to cut that number is to skip Code Review on PR Steward's pushes.